**I've run plenty of eval comparisons and usually log only the score difference. What else does Anthropic's single-agent-loop-kit expect me to record for each change?**

Each change block in the kit's `skill/templates/PLAN.md` template asks for several more items. Tasks that changed score are listed, each with its cause from the trace. Tasks that changed route but not score get their own line, including what the new route costs. The block also records what was edited in the main agent's prompt and tool list, what was checked with no model (unit tests, direct tool calls), and anything skipped or not measured. If there were reruns, the log gives the variant names, the commit each side ran on, and each task over all reps, that is, across all the repeated runs.